**A plugin MCP server whose token comes from a script**

Some remote MCP servers get their token from a script. If a plugin brings such a server to Claude Desktop on 3P (third-party), the plugin's `.mcp.json` file isn't the place to configure that. The administrator instead creates an entry in `managedMcpServers` with the plugin server's `url` and a `transport`, which makes the app use that entry in place of the plugin server, and sets `headersHelper` on it.